**Q: Security patch deadline for MCP SDKs: same for every tier?**

No. Under SEP-1730, the Model Context Protocol (MCP) SDK tiering proposal created on 2025-10-29, the fixed deadline was set for Tier 1, the fully supported tier, whose SDKs must address security issues within 7 days. All tiers, including Tier 2 (committed to full support) and Tier 3 (experimental), are encouraged to follow security best practices, which is an encouragement and carries no stated deadline.

Security also figures in testing, because the conformance tests include security validation. SEP-1730 is Final and serves as a historical record of the accepted design, with the current MCP specification and its changelog holding the authoritative requirements.